**Q: I started `claude`, got a popup saying "Claude in Chrome extension detected", and hit Esc to get rid of it. I figured that only dismissed it for now, but Claude Code hasn't offered again. What happened?**

Pressing Esc counts as an answer. That dialog changes Claude Code's **Enabled by default** setting for Chrome:

- **Yes, use my browser** turns the setting on and connects the current session to your browser.
- **No, keep browser tools off**, or Esc, turns the setting off, and Claude Code stops offering to set up Chrome.

So your Esc was treated as a no. The choice is reversible: run `/chrome` to change your answer for later sessions.